The failed-run rule for scheduled Security posture reads from Anthropic's Compliance API Activity Feed is to stop. Once a request has gone through the Compliance API's error-handling retries and still fails, end that run. The following run reads its entire 4-hour look-back window again. For the case where runs keep failing, or are stopped, for longer than 4 hours, the next daily re-read, which looks back 15 days, reads the activities they missed.